Content blocks of type `compaction` appear in Claude Messages API responses when threshold compaction fires. Threshold compaction is a beta feature, enabled with the `compact_20260112` edit and the `compact-2026-01-12` beta header, that summarizes older context once input tokens reach a set threshold. The block comes first in the assistant response, and its `content` field holds the summary text. In this example output, a `text` block follows it:

```json
{
  "content": [
    {
      "type": "compaction",
      "content": "Summary of the conversation: The user requested help building a web scraper..."
    },
    {
      "type": "text",
      "text": "Based on our conversation so far..."
    }
  ]
}
```